**What should I check before spending money on repeated improvement rounds for my Claude application?**

Put two numbers side by side: the eval's noise floor and the smallest improvement you would act on. For a pass rate, the noise floor is about `1/sqrt(n·reps)`, where `n` counts cases and `reps` counts repetitions per case. With 25 cases and 2 reps it is roughly ±14 points, so a team that would ship on a five-point gain can't see that gain. Budget cases and repetitions together before hill-climbing (iterating on the app against the score) begins. If you skip this comparison, you may pay for several rounds and only then learn that the eval could never have detected the win.